Preserving network behavior after self-hosted Claude Managed Agents 0.14.0 takes a different action on each platform. With Docker Compose, clients on other machines need a TLS proxy placed on the Docker host, because `127.0.0.1` is the only address where port 8400 listens. With Kubernetes, the earlier egress default continues if you use `publicInternet` and also set `egress.clusterCIDRs` and `egress.cmaServer`. Whichever mode you pick, `helm upgrade` requires each sandbox values file to state it in `egress.mode`.